Riders of a city bike-share scheme were overcharged for an afternoon. Claude had patched the fare script at a developer's request, the pipeline saw "Successfully replaced text", and it deployed the file straight away.

That message came from the pipeline's own handler for Claude's text editor tool (`str_replace_based_edit_tool`). It confirms that a `str_replace` command swapped one piece of text for another, and it says nothing about whether fares still add up. After Claude changes a file with the tool, the changes should be verified, either by running tests or by checking that the code still works as expected.

For the fare script, the step between edit and deployment could run the existing test suite, or price a few known trips and compare the totals. A syntax check with Python's `ast.parse` is a lighter option for `.py` files. The tool is client-side, so the application adds this step itself.